**Threat model: an attacker obtains one Linked billing access token**

*System.* An app uses Linked billing, part of the Claude Platform OAuth beta, and holds a separate OAuth access token for every customer it has linked. An access token is a bearer credential that charges Claude usage to the customer it was issued for.

*What the attacker can do.* Possession is enough. Whoever has the token can run up charges for that customer until it expires, and an access token lasts at most 1 hour. On `/v1/messages` and `/v1/chat/completions`, the token bills the customer by itself, so the attacker needs neither the `anthropic-user-profile-id` header nor `billing_policy`.

*What the attacker cannot do.* The token bills one customer and no other, so a leak from one tenant's deployment can't put charges on a different tenant. Its reach is also narrow: apart from the two endpoints above, it is accepted only on `/v1/messages/count_tokens` and the Models endpoints.

*Prevention.* Put each customer's access token, refresh token and both expiry times in a secret store, and grant read access to the refreshing service alone.

*Response.* The order of steps matters after a leak. Unlink the customer first, and link them again afterwards.

*Events that are not leaks.* Three other situations also call for linking the customer again:

- The refresh token has been lost.
- A used refresh token was sent again more than 30 seconds after its first use, which ends the customer's connection.
- The refresh token is nearing its expiry, at most 1 year from the code exchange that linked the customer. Link again before that date.